**Audit of our Claude agent logs: 212 `model_binding_mismatch` entries, 3 `prefix_binding_mismatch`. I was going to chase the big number first. Sensible?**

Chase the three. The Claude API runs two checks on a replayed `thinking` block. The model check comes first and asks whether the current model reads blocks from the model that produced it; an unreadable block is dropped, not rejected. The resulting `model_binding_mismatch` entries after a model switch are expected and unbilled, so if those 212 follow switches, they say nothing about your code.

The prefix check asks whether the conversation before the block is unchanged. A model switch by itself never fails it, so `prefix_binding_mismatch` points at something your harness altered. It is the only one of the two that counts as a harness finding.